`mcp_servers` can be cleared in an `agent_with_overrides` object when creating a Claude Managed Agents session (beta), but the request returns a 400 error if the session's effective `tools` still holds an `mcp_toolset` that references one of the agent's MCP servers. To avoid the error, send a `tools` override in that same request, listing the tools to keep and dropping those `mcp_toolset` entries.